Tomás, a sales operations analyst, asked Claude for a slide deck from Python. The reply talks about the presentation, yet nothing has appeared on his laptop. With Claude Skills (beta), the file is created in Claude's code execution environment and is then downloaded through the Files API by its file ID. The Claude Cookbook notebook "Introduction to Claude Skills" (October 2025) does this with helpers from its own `file_utils` module. Here `client` is the Anthropic Python SDK client, `pptx_response` is the response, and `OUTPUT_DIR` is the target folder:

```python
from file_utils import download_all_files, extract_file_ids, print_download_summary

file_ids = extract_file_ids(pptx_response)
if file_ids:
    results = download_all_files(
        client, pptx_response, output_dir=str(OUTPUT_DIR), prefix="q3_review_"
    )
    print_download_summary(results)
```

`extract_file_ids` gets the IDs, and `download_all_files` saves the files and returns results carrying `success`, `output_path` and `size`. `print_download_summary` reports those results.